**`expires_at` and the sandbox credentials file**

`expires_at` records, in Unix seconds, when a Linked billing customer's access token expires. It is one of three fields in `credentials/customer.json`, the file from which a sandboxed agent's client reads the token:

```json
{
  "type": "oauth_token",
  "access_token": "sk-ant-oat01-...",
  "expires_at": 1793635200
}
```

The `credentials` folder sits beside `configs` in the same configuration directory as the profile. Write the file before the agent starts, then rewrite it right after every refresh. The Anthropic SDK picks up each new token with no restart. Linked billing is a feature of the Claude Platform OAuth Beta Service.